Mechanics at a bus depot dictate repair notes, and Claude Sonnet 5.6 on Amazon Bedrock turns them into work orders. An occasional 400 sends the developer hunting for a malformed request, although identical code handles other notes.

The request is valid. The service uses structured outputs, which hold replies and tool inputs to a JSON schema. When output from Claude Opus 5.6 or Claude Sonnet 5.6 never matches it, the Claude API normally answers 200 with `stop_reason: "schema_enforcement_failed"`. Amazon Bedrock returns a 400 instead, or an `error` event on a stream. On a message thread, a stream that has already sent part of the tool call also ends with that event.

Treat these like the stop reason: discard the output, run none of its tool calls, and resend (on a thread, as a new thread). After another failure, compare the prompt's keys and values with the schema's.